**Does `disableAllHooks` affect anything besides hooks in Claude Desktop?**

*We switch hooks off company-wide with that key. Now I'm adding a Create Dev box command for SSH sessions. The two seem unrelated, so I wasn't going to touch it.*

They are linked. When you disable hooks with the `disableAllHooks` settings key, your `sshHostCommands` entries are turned off as well. Those entries are what put an item such as **Create Dev box** in Claude Desktop's environment selector, letting users build a remote machine with your command-line tool and connect over SSH. Review `disableAllHooks` before deploying, because your entries won't work while that key is disabling hooks. After deploying, confirm the result in the environment selector on a test computer.